**Cost per task**

Cost per task is what an agent on the Claude API spends to finish one complete job, counted across every turn it takes. It is the measure to use when optimizing an agent's cost, in place of cost per token. Per-token price says nothing about how many turns a job needs. A model with a higher sticker price can turn out to be the cheaper option when it completes the work in fewer turns, and only the per-task figure captures that.